**The warning is still showing, but you haven't been cut off**

Kenji, a graduate student on Claude Pro, paid in advance to keep working past his plan's limit. Deep in his thesis revisions, he still sees a notification saying he's approaching his usage limit, and he starts copying his notes out in case he gets locked out.

He doesn't need to. On paid Claude plans (Pro, Max, and Ultra) with usage credits enabled, requests switch to pay-as-you-go pricing once the included limits are fully used. The notification about approaching the limit may briefly remain visible during that switch. As soon as his next request goes through on usage credits, it changes to "Now using credits."

Kenji can simply send his next message. That usage is billed at standard API rates and continues until he reaches his monthly spend limit or his balance runs out with auto-reload off.